**Q: Does on-demand tool loading in the Agent SDK work with Claude Sonnet 4? We run some workloads on Google Cloud's Agent Platform, if that matters.**

It matters. The feature is called tool search, and the Claude Agent SDK generally supports it on Claude Opus 4, Sonnet 4, Haiku 4.5, and later models. Google Cloud's Agent Platform has a higher bar: Opus 4.5, Sonnet 4.5, Haiku 4.5, or later. Sonnet 4 therefore qualifies in general but not on Agent Platform.

With an earlier model, the SDK loads tool definitions upfront instead, and the `ENABLE_TOOL_SEARCH` environment variable can't override that. On Agent Platform, the earlier models' serving stacks reject the required beta header. Check your version too: before Claude Code v2.1.221, the SDK disabled tool search for all Agent Platform models unless `ENABLE_TOOL_SEARCH` was set.